**Worked example: a shift with no clock-out**

Suppose an owner who uses Gusto asks for the timecards to be checked, and one worker's shift has a clock-in but no clock-out. The payroll-prep skill, part of Anthropic's small-business plugin, prescribes the following handling.

The hours come from `list_time_records`, whose `source` field is read before anything else. Here it says `native`, so the records are shifts with clock-in, clock-out and breaks, and `get_time_sheet` is of no use because it refuses native shift ids. Had the field said `third_party`, the records would be timesheets from the company's time-tracking partner, with `get_time_sheet` giving per-day line items. With `none`, Gusto would hold no hours and a spreadsheet would supply them.

The records are normalized to one row per person per day: date, in, out, break, regular hours, overtime hours, PTO, and the job or class where labor is tracked to jobs. This worker's row lacks an out time.

A missed punch is an anomaly, like an overtime spike, a rate change, a mid-period hire or termination, or hours off the schedule. It is raised with the owner and not quietly corrected. The skill's reasoning is that a wrong invoice can be fixed next week, while a wrong paycheck leaves someone unable to cover rent and can cost an owner the crew, so "the machine assembles and checks, the owner decides."

If the owner supplies the real times, they are shown back to the owner and then written with `record_time` as an `update` of the existing shift, not as a second entry. No other route changes a punch, and an assumed time is never written. If the worker is a contractor, the confirmed hours come back with blank clock times on re-read and must not be written again.